**How do I get my product into Claude so people can use it everywhere, not just in one app?**

You build a plugin. In Claude, a plugin is a package that carries your product or workflow, and a person adds it one time. After that they use it on claude.ai, in the Claude desktop and mobile apps, in Cowork, and in Claude Code, Anthropic's command-line coding tool. The package holds whatever your integration needs, such as a connection to your product or instructions for your workflows. Keep in mind that chat, Cowork, and Claude Code each load different parts of a plugin, so check which features each of them supports while you design yours.